Victor's company sold a warehouse customer a bundle: scanners, installation, a year of support and a performance-linked fee, all in one agreement. As revenue accountant he must decide what counts as earned and when. The journal-entry-prep skill in the finance plugin of Anthropic's knowledge-work-plugins repository says to follow the ASC 606 five-step framework for contracts with customers. Its considerations include identifying the distinct performance obligations in each contract and determining the transaction price, including variable consideration such as Victor's performance-linked fee. The transaction price is then allocated to the performance obligations, and revenue is recognized as or when those obligations are satisfied. The skill adds that contract-level detail should be maintained for audit support, so Victor keeps his analysis for this agreement on file. It does not provide financial advice, and it asks for professional review before posting.